# Lab notes: structure-activity work with Claude's ChEMBL connector

Structure-activity relationship (SAR) analysis studies how a molecule's structure relates to its activity, and chemists use it to improve the properties of a lead compound. The ChEMBL connector in Claude supports SAR analysis and compound optimization with data from EMBL-EBI's ChEMBL database. Three kinds of request illustrate the range.

**Analogs of a named drug.** A prompt can set a similarity threshold and ask for a comparison:

```
Find structural analogs of imatinib with similarity > 85% and compare their target selectivity profiles
```

**Analogs of a structure.** A structure can be given in SMILES, a text notation for molecules:

```
Show me compounds similar to this SMILES structure: CC(=O)Oc1ccccc1C(=O)O, and compare their bioactivity against cyclooxygenase
```

The connector's `compound_search` tool finds molecules by SMILES structure as well as by name or ChEMBL ID. It returns molecular properties, synonyms, approval status, and ATC classifications.

**Drug-likeness checks.** A chemist can ask how a compound measures against drug-likeness criteria:

```
What are the ADMET properties for aspirin? Does it pass Lipinski's Rule of Five?
```

The relevant tool here is `get_admet`, which provides properties for drug-likeness assessment. These include lipophilicity (ALogP), polar surface area, hydrogen bond donors and acceptors, Rule of Five violations, and QED drug-likeness scores. They are calculated molecular properties, which sets them apart from the quantitative activity measurements that the connector's `get_bioactivity` tool retrieves.